# Exercise: a queue monitor in Python

**Task.** A team runs Claude Managed Agents (beta) with a self-hosted environment, in which its own workers claim work items from Anthropic's queue and execute the agent's tools. Write a small Python helper that reads the queue's statistics and can stop one work item. State which credential it uses and where it should be deployed.

**Solution.**

```python
import anthropic

client = anthropic.Anthropic()  # API key; run this away from the worker host


def show_queue(environment_id: str) -> None:
    print(client.beta.environments.work.stats(environment_id))


def stop_item(work_id: str, environment_id: str) -> None:
    print(client.beta.environments.work.stop(work_id, environment_id=environment_id))
```

**Marking notes.**

- *Namespace.* Both methods live under `client.beta.environments.work`. The `stats` method takes the environment ID, while `stop` takes the work ID first and the environment ID as a keyword.
- *Results.* A `stats` response is a `"work_queue_stats"` object whose fields, besides `type`, are `depth`, `pending`, `oldest_queued_at` and `workers_polling`. A `stop` call reports `work.state`.
- *Credential.* An answer that reuses the worker's client, built as `AsyncAnthropic(auth_token=environment_key)`, loses marks. The environment key doesn't authenticate these control-plane calls. They require `x-api-key` and fall under the `managed-agents-2026-04-01` beta header.
- *Placement.* An answer that installs the helper beside the worker also loses marks. It would need `ANTHROPIC_API_KEY` on the host where agent tool calls such as bash execute, exposing a key scoped to the whole organization. A separate operations machine avoids that exposure.